# How to lock Claude Code's sandbox network allowlist for an organization

An administrator who wants sandboxed commands in Claude Code to reach only approved hosts can make managed settings the sole source of allowed domains.

1. **Use managed settings.** The Boolean `sandbox.network.allowManagedDomainsOnly` is accepted only in the managed settings your organization deploys. Its default is `false`.

2. **Turn the key on and list the approved hosts.** This managed-settings.json limits the allowlist to GitHub and npm:

```json
{
  "sandbox": {
    "network": {
      "allowManagedDomainsOnly": true,
      "allowedDomains": ["github.com", "*.npmjs.org"]
    }
  }
}
```

3. **Tell developers their additions will be ignored.** Ordinarily `allowedDomains`, the list of pre-allowed hosts, can go in user, project, local, or managed settings, with limits on the project and local files. Once `allowManagedDomainsOnly` is set, only the managed list counts. The sandbox honors managed allow entries, including managed `WebFetch(domain:...)` allow rules, and automatically blocks a domain they don't allow.

4. **Expect deny lists to keep working.** The lock covers allow entries. Claude Code still merges `sandbox.network.deniedDomains` from every settings source the session loads, so a developer's block on a host continues to apply.

5. **Review `WebFetch` separately.** By default the `WebFetch` tool doesn't read `allowManagedDomainsOnly`. Its own permission rules still decide what it can fetch.